**Briefing: MSApps Python LSP in the Claude marketplace**

MSApps Python LSP is a plugin listed in the Claude marketplace. Its maker is MSApps, and its purpose is to give Claude real-time code intelligence for Python, meaning information about what a piece of Python code means and how its parts refer to one another.

**What it provides.** The plugin works through the Pyright language server. A language server is a program that analyzes source code and answers questions about it. The listing names four capabilities:

- type errors, which are places where the types in the code do not agree
- go-to-definition, which locates where a name is defined
- find references, which locates where a name is used
- hover, which returns information about a particular symbol

**Who stands behind it.** The Claude marketplace shows a developer tier for the plugin, and for MSApps Python LSP that tier is Verified. The marketplace explains the label in one sentence: "Verified plugins come from developers whose identity Anthropic has verified." The statement concerns the developer's identity, and the plugin itself is the work of MSApps.

**Where it is filed.** MSApps Python LSP appears under two marketplace categories, Engineering and Code.

**What runs locally.** The plugin includes a component named `python`, which the listing marks "Runs on your computer". That component ships alongside a skill named `python-lsp`.